**Design note: who can use the MCP server we build**

*Proposal.* Our team will build an MCP (Model Context Protocol) server so that Claude can use an API we have access to. This note records where that server will be usable and what we need to learn first.

*Use with Claude.* When the server has connected Claude to the API, Claude can work with it in chat, in Claude Code, and in apps we build with the Claude API. Colleagues who talk to Claude in chat, developers in Claude Code, and our own Claude API apps are therefore all in scope.

*Use outside Claude.* The server won't be tied to Claude alone. MCP is an open-source standard, which means that another AI assistant or a code editor can use our server as long as it supports MCP. If someone asks whether a particular editor or assistant will work, the thing to check is whether that product supports the protocol.

*Skills required.* The work has three parts: writing the MCP tools, testing them, and hosting the server so that people other than its authors can use it. The Claude Academy course on building an MCP server (academy.claude.com/courses/build-an-mcp-server) teaches those three skills, so we suggest that the developers on this project take it before starting.